**If I add our own connector in Claude for Government, does every product get it with every tool on? And will Claude run those tools without asking people?**

You control the first two, and the answer to the last is no. While adding a custom connector, meaning a link from Claude to a system of your own, you set two things before saving:

- **Apply to** picks the products that receive the connector. You can choose Claude Desktop only, for example.
- **Tool policy** lets you switch off any of the server's tools that you do not want.

Leaving a tool on does not approve it in advance. Members are still asked before Claude uses an allowed tool.